**Can I put `*.example.com` in the Git allowlist for self-hosted Claude Managed Agents so all our Git hosts work?**

No, wildcards aren't supported. The setting `git.allowed_hostnames` (environment variable `CMA_GIT__ALLOWED_HOSTNAMES`) names the Git hosts that a session's repositories can be on, and it matches hostnames exactly. An entry doesn't extend to its subdomains either, so `example.com` won't admit `git.example.com`. List each host by its full name.

Ports need attention as well. A bare hostname allows port 443, while an entry that names a port, like `git.example.com:8443`, allows that one port. The setting has no default, and until you set it the server accepts no repositories at all.